Ingrid runs quality assurance for a web shop. Tidying her Claude Code setup, she tries to turn off a small helper plugin she doesn't remember using. Claude Code declines and shows her a longer command instead.

The refusal comes from a dependency. A Claude Code plugin can declare other plugins that it depends on, and for marketplace plugins Claude Code takes those links into account. When another enabled plugin still needs the one you named, Claude Code refuses to disable it and prints a chained command that disables both plugins in the right order.

In Ingrid's case, her testing plugin depends on the helper. If she still wants the testing plugin, she leaves the helper enabled. If she can do without both, she runs the chained command Claude Code printed, with no need to work out the order herself.